**Q: Does the memory tool wrap my other tools somehow, like altering how web search works? What is it actually for?**

It doesn't wrap or alter anything. On the Claude API, the memory tool (`memory_20250818`) is orthogonal to the rest of your toolset, meaning it operates independently of those tools. Web search, web fetch, bash, and any others behave the same whether or not `memory` appears in the `tools` array.

What memory adds is a place for Claude to write facts down and retrieve them later. Without it, those facts would be lost when the context window resets. A research agent, for instance, could record a finding in one session and read it back in a later one, while web search continues to work as before.